A desktop automation assistant on Claude Mythos 5.2 lets users plug in a calendar connector halfway through a chat. The app adds the new tools to the request, and the connector later re-sends its list after reconnecting. Each time, earlier reasoning stops validating.

Mythos 5.2 has preserved thinking: every `thinking` block's signature records the set of `tools` along with the system prompt and prior messages, so a tool list that grows counts as an edit. The Claude API beta `inline-tools-2026-09-15` provides an append-only form, one that leaves what was already sent unchanged. It covers three cases: tools learned mid-session, changes to a tool that keeps the same name, and connectors that re-list their tools.

Before adopting it, the developer checks the platform pages for availability, then measures it as one more scheme.